**One mandatory input, one input with two choices**

A lawn-care scheduling app asks `claude-opus-5-6` whether crews should mow today. Its weather backend always needs a place, can take a temperature scale, and understands only two spellings of that scale. The developer has been cleaning up values such as "F" and "metric" by hand.

A user-defined tool in the Claude Messages API `tools` parameter states those rules in its `input_schema`, a JSON Schema object for the expected parameters:

```json
{
  "name": "get_weather",
  "description": "Get the current weather in a given location",
  "input_schema": {
    "type": "object",
    "properties": {
      "location": {
        "type": "string",
        "description": "The city and state, e.g. San Francisco, CA"
      },
      "unit": {
        "type": "string",
        "enum": ["celsius", "fahrenheit"],
        "description": "The unit of temperature, either 'celsius' or 'fahrenheit'"
      }
    },
    "required": ["location"]
  }
}
```

Because `location` appears in `required`, the tool expects it in every input object. The `unit` string is left out of `required`, which makes it optional, and its `enum` limits it to `celsius` or `fahrenheit`.